`replicas`, `strategy` and `publishNotReadyAddresses` are the three fields to change when you scale Claude Code's self-hosted Agent Proxy beyond one pod with the example Kubernetes manifests. Raise `replicas` in the Deployment, switch the `strategy` type from `Recreate` to `RollingUpdate`, and delete `publishNotReadyAddresses` from the Service. Then apply the manifests. With two replicas, the Deployment contains these lines:

```yaml
spec:
  replicas: 2
  strategy:
    type: RollingUpdate
```